**Clever idea: cache a 95,000-token manual so that only my 10,000 fresh tokens count toward Claude Haiku 5.5's cheaper tier. Works?**

No, that request lands in the higher tier. Claude Haiku 5.5 has two sets of prices, and a request whose prompt is over 100,000 tokens pays the higher set. Prompt length counts all of the request's input tokens, including cache reads and cache writes. Your prompt is therefore 105,000 tokens long whether the manual is being written to the cache or read from it. The higher prices apply even when part of the prompt is a cache hit. To show the gap, Batch API input on Claude Haiku 5.5 costs $0.05 per million tokens for prompts up to 100,000 tokens and $0.25 above that.